The WordPress plugin for Claude includes eight tools with "domain" in their names on its Claude marketplace listing. Going by those names, they cover attaching and detaching a domain, domain details, DNS and domain forwarding.

```
wpcom-attach-domain-to-site
wpcom-detach-domain-from-site
wpcom-domain-details
wpcom-domain-dns-public-check
wpcom-domain-dns-records
wpcom-domain-forwarding-delete
wpcom-domain-forwarding-list
wpcom-domain-forwarding-save
```

Connecting a domain is also among the tasks the listing names for a site the user already has.